Claude Code can carry out the setup of customer-managed encryption keys (CMEK) with Azure Key Vault for you. Give it this prompt, which begins with `/claude-api`:

```text
/claude-api help me configure a customer-managed encryption key with Azure Key Vault
```

The setup in question involves creating a key in your Azure vault, giving Anthropic access to it, and putting it to use in Claude Platform or Claude Enterprise.